Aisha reads a hiring analysis produced by her team's agent and wonders whether the finance specialist behind it actually ran the calculation script. The specialist works in its own context, and she has been scrolling through activity output to check.

Hooks in the Claude Agent SDK can record this. A hook is a script that executes automatically and deterministically before or after specific tool calls, and it can capture a subagent's activity too. In the Claude Cookbook's Python chief of staff example, if the financial-analyst subagent invokes the `hiring_impact.py` script, the run is logged in `chief_of_staff_agent/audit/tool_usage_log.json`. Aisha could open such a file to confirm the run.

The example keeps hook scripts in `chief_of_staff_agent/.claude/hooks` and configures them in `chief_of_staff_agent/.claude/settings.local.json`, watching Bash, Write and Edit calls. It loads them with `setting_sources=["project", "local"]`.